The advisor tool involves two roles on Claude Platform: an executor model, which is faster, and an advisor model, which is more capable. The tool lets the executor consult the advisor mid-generation. What the executor can obtain from that consultation is a plan or a course correction.